Delete file in the Compliance API accepts the `claude_file_` IDs collected from a claude.ai chat either before or after that chat is deleted. It removes the file even when another chat or project uses it. For a file that is already deleted, it returns 404. The endpoint is available to Claude Enterprise organizations.